To avoid debugging the same problem twice, a project can write its pitfalls into CLAUDE.md so that future Claude sessions see them. Suppose a test suite shares database state and so must run sequentially with `--runInBand`; a one-line note under a Gotchas heading records both the requirement and its cause. That example, and the recommendation to add gotchas and non-obvious patterns generally, come from update-guidelines.md in the claude-md-improver skill of Anthropic's CLAUDE.md Management plugin.